Input token counts look too high in a screenwriting app where `claude-opus-5-6` repairs scene headings inside script files. The prompt is a single sentence, yet requests that allow file edits carry almost a thousand tokens more than the developer budgeted.

The gap comes from the text editor tool, the Anthropic-defined tool on Claude Platform for viewing, creating and editing files. On Claude 4.7 and later models, and on Claude Mythos Preview, version `text_editor_20250728` needs 974 input tokens in addition to the base tokens. This Python SDK request includes that overhead:

```python
import anthropic

client = anthropic.Anthropic()

response = client.messages.create(
    model="claude-opus-5-6",
    max_tokens=1024,
    tools=[
        {
            "type": "text_editor_20250728",
            "name": "str_replace_based_edit_tool",
        }
    ],
    messages=[
        {"role": "user", "content": "Fix the scene headings in drafts/act_one.txt."}
    ],
)
```

The developer adds 974 to the input budget, priced at the model's standard input rate. Claude 4.6 and earlier models need 745 additional tokens for the same tool version.